Picture three middleware on an Anthropic SDK client, named X, Y and Z, each one a function that intercepts requests and responses. X forwards the request to Y, Y forwards it to Z, and Z's forwarding call sends it with the HTTP client. The response travels back through Z, then Y, then X. If the SDK retries, the trip repeats, and the calling code gets its result after the final attempt. The parameter that each function calls to forward the request is known as the next handler.